**Q: I'm in marketing, not a Salesforce admin. My guess is that Blackthorn Forge MCP is meant for people like me as well. Is that right?**

That is right. Blackthorn describes the audience for Blackthorn Forge MCP as planners, marketers and ops teams, so marketers are named explicitly. The description carries one condition: it is built for teams that run their events on Blackthorn's Salesforce-native package. The product is an MCP server, a set of tools that Claude can call, and its job is to let Claude operate Blackthorn Events in your Salesforce org. A marketer whose team uses that package could, for example, ask Claude to schedule an email campaign or pull its performance metrics.